**Need a test fixture: exact Claude API error JSON when retention settings block Claude Fable 5.2?**

Return HTTP 400 with this body:

```json
{
  "type": "error",
  "error": {
    "type": "invalid_request_error",
    "message": "In order to access this model, your organization or workspace must have data retention enabled."
  }
}
```

Claude Fable 5.2 is a Covered Model, meaning it requires 30-day data retention unless your organization qualifies to use it with zero data retention. The Claude API sends this response when your retention configuration doesn't meet that requirement, and the same fixture fits Claude Fable 5.1, Claude Fable 5 and Claude Opus 5.6. Don't reuse it for Claude Mythos 5, 5.1 or 5.2, because those models respond with a 404 `not_found_error` instead.